**Front end and server in a chat app with an agent**

Rendering the conversation is one job, and keeping the transcript, executing tools, and producing live updates is another. Anthropic's quickstart apps for Vercel's Chat SDK, assistant-ui, and CopilotKit (AG-UI) assign the first job to the chat framework. The second happens server-side, where tools run in a sandbox and events stream out for the front end to draw. The component responsible is a session of Claude Managed Agents, a beta feature of Claude Platform, and it is the running agent instance that executes the agent loop.